# Sensitivity Tables and Scenarios Compared

The returns-analysis skill belongs to the valuation-reviewer agent plugin in Anthropic's GitHub repository anthropics/financial-services. It exists to build quick sensitivity tables of IRR (internal rate of return) and MOIC (multiple on invested capital) for private equity deal evaluation, varying entry multiple, leverage, exit multiple, growth and hold period. Two of its steps test a deal beyond the base case, and they differ in shape.

| | Sensitivity tables (step 3) | Scenario analysis (step 4) |
|---|---|---|
| Count | Four matrices | Three scenarios |
| Layout | Two-way grids | Bull, Base and Bear columns |
| Returns shown | Both measures in each cell, as "IRR / MOIC" | Separate MOIC and IRR rows |
| Workbook form | Tables with conditional coloring | Scenario summary |

Every sensitivity matrix has exit multiple as one of its two variables. It is paired with entry multiple, with EBITDA growth at a fixed entry, with leverage at fixed entry and growth, and with hold period. For the first matrix, the template places entry multiples of 7x to 10x in the rows and exit multiples of 6x to 10x in the columns.

The scenario table instead describes three whole cases. Each one shows revenue CAGR (compound annual growth rate), exit EBITDA margin, exit multiple, exit EBITDA, MOIC and IRR.

Both exhibits go into the skill's Excel workbook, alongside an assumptions tab and the returns calculation. Claude also prepares a one-page returns summary suitable for an investment committee (IC) deck.